An intake coordinator at a health insurer receives a request for an imaging procedure, and the ordering physician's identifier can't be confirmed. She wants to know whether the AI review tool will reject the request outright.

It won't, under the default settings. The Prior Authorization Review Skill in Anthropic's anthropics/healthcare repository follows the rules in `references/rubric.md`, whose default policy is Lenient Mode. When the provider's NPI, the identifier the skill checks to verify the provider, is not verified, the rubric's action is PENDING, with a request for provider credentialing documentation. Provider verification is the first check in the rubric's order, so this result comes before codes or medical necessity are evaluated. The hold fits Lenient Mode's goal of asking for additional information instead of denying. The PENDING recommendation is a draft for a human reviewer to confirm.